A junior lawyer at a sporting goods retailer reviews a confidentiality agreement that forbids disclosure in all circumstances. She asks herself what the draft ought to say about a case where the law itself requires disclosure.

The answer is the legal compulsion carveout, one of five standard exceptions that the triage-nda skill says should all be present in a non-disclosure agreement. The skill is part of the Legal plugin in Anthropic's knowledge-work-plugins repository.

It defines legal compulsion as the right to disclose confidential information when required by law, regulation or legal process. The right comes with a condition: notice goes to the disclosing party, the side that shared the information, where such notice is legally permitted.

She should therefore look for both elements, the right to disclose and the notice provision. A draft with a blanket ban lacks this carveout.